Case 17 in the eval of a Claude-based library catalog assistant failed at the start and passes now, and the developer can only guess why. The `/claude-api hillclimb` workflow, which alternates app changes with eval runs, saves every conversation verbatim, per round, with one file per rep (a repeated run of a case). Its analyzer, which reads transcripts between rounds and is handed only the train cases, can diff `baseline/traces/case_17_rep0.json` against `v2/traces/case_17_rep0.json` to see exactly what behavior changed.

Each file is a JSON list of `{role, content, thinking?, name?}` turns, and `role` is `system`, `user`, `assistant`, `tool_call` or `tool_result`:

```json
[
  {"role": "user", "content": "Is the 1998 edition on the shelf?"},
  {"role": "assistant", "content": "Yes, one copy is available."}
]
```